**Worst-case wait for one `await` with default settings?**

*I'm budgeting a background worker around the Anthropic TypeScript SDK. Ten minutes is the ceiling for a non-streaming `client.messages.create()`, right?*

Ten minutes is the ceiling for one attempt, not for the call. The default `timeout` of 10 minutes applies to each attempt separately, and `maxRetries` defaults to 2, which allows three attempts in all. An attempt that times out is retried, and `APIConnectionTimeoutError` is thrown only when the last attempt times out as well. Three full timeouts add up to 30 minutes, plus the waits between attempts.

To shrink the budget, lower either number:

```typescript
import Anthropic from "@anthropic-ai/sdk";

const client = new Anthropic({ maxRetries: 1, timeout: 120 * 1000 });
```

Setting `timeout` also turns off the SDK's check for long non-streaming requests.